**Q: Every new round of interviews makes my findings doc out of date, and PMs keep reading old copies. Can Claude Cowork help?**

Ask Claude to publish the themes as an artifact, which gives the product team a single link to use. After running the synthesis in Claude Cowork, you could send:

```
Publish those themes as an artifact for the product team. Keep a "what shifted since last round" note at the top.
```

That note shows readers what changed as interviews were added. To refresh the artifact, you have two options: re-run the skill you use for synthesis (for example, a custom `/interview-findings` skill you saved from an earlier task), or schedule that skill so it refreshes on a timetable.